# Reading every project row across multiple pages

An organization may have more chat projects than fit in one response, since a page holds 100 results by default and at most 1000 through `limit`. To collect the rest, take the cursor string from each response, send it back in the `page` query parameter, and stop once the cursor comes back null. That cursor is `next_page`, an opaque value returned by Get Chat Project Usage (`GET /v1/organizations/analytics/apps/chat/projects`), a Claude API endpoint for Claude Enterprise organizations calling with a `read:analytics` key.